**Stopping a model switch or a skill's shell command**

Canceling a requested model change in Claude Code is possible with top-level `decision: "block"`, and finer control comes from `hookSpecificOutput.permissionDecision` set to allow, deny, or ask, explained by `permissionDecisionReason`. Those options belong to the `PreModelSwitch` hook. For a shell command in a skill that's loading, the same two permission fields or the top-level `decision` are accepted, yet blocking is the only effect available. That second event is `PreSkillShellCommand`.